In Managed Agents, service tiers are not available, so Priority Tier cannot be applied to work run there. Service tiers are a legacy Claude API feature, and Priority Tier is the one that places requests ahead of all others to help minimize "server overloaded" errors. The API that does support them is the Messages API, on select models. Even there, Priority Tier depends on a capacity commitment that the organization already holds, because Anthropic has stopped selling new commitments.